The `path` attribute of an item from `anthropic_beta_memories`, the memory-listing data source of the Anthropic Terraform provider, is the memory's hierarchical path within its memory store. An example is `/projects/foo/notes.md`. Four rules apply to paths: they always start with `/`, they are case-sensitive, they are unique within a store, and their maximum length is 1,024 bytes.